Exposing a laptop's local port through a tunnel won't let Anthropic reach a verdict server, even for a quick trial. The obstacle is Anthropic's network policy, which blocks reverse-tunnel hosts such as ngrok. The supported route is to deploy the server on a domain under your control and give the administrator that URL. This restriction belongs to Inference hooks, the feature (for Claude Enterprise organizations only) that sends governed requests to an AI security server.